A solo founder named Tomasz needs a batch of made-up inputs to try against his support prompt. Every request he sends starts from nothing, and he wants each new input written with the earlier ones in view.

The Claude Cookbook recipe "Generate synthetic test data for your prompt template" keeps a running list for this. It is written in Python with the `anthropic` SDK and `claude-sonnet-5-5`. Each parsed test case is a dictionary, `extracted_variables`, that maps variable names to generated values. Tomasz appends it to `USER_EXAMPLES` and passes the list to `get_test_data`, the recipe's own helper for requesting a test case:

```python
USER_EXAMPLES.append(extracted_variables)
result = get_test_data(prompt_template, USER_EXAMPLES, planning_text)
```

That call uses the earlier test cases as examples. `planning_text` is the saved plan describing realistic values. Running the code in a loop produces more test cases, and `USER_EXAMPLES = []` resets the list.